The `/claude-api` command accepts two useful requests for a move to Claude Sonnet 5.6. The first carries out the migration on an existing project:

```text
/claude-api migrate this project to claude-sonnet-5-6
```

The second only reports which parts would break and leaves the code as it is:

```text
/claude-api list what breaks moving to claude-sonnet-5-6. Don’t edit code.
```

Both requests name the target by its model ID, `claude-sonnet-5-6`. The choice between them depends on whether Claude should change the project or describe the breakage.